`inference_geo`, the pin that can be set within an agent's model configuration, stays fixed for the lifetime of a session in Claude Managed Agents (beta). So does the rest of the model configuration, and so does the configured `system` field. None of them can be edited once the session exists. One route for later system-level input remains open: sending a `system.message` event between turns appends context to the session without changing the configured `system` value.